**Which events a plugin hook can respond to**

To attach an automatic handler to activity in Claude Code, a plugin author first picks an event name. Nine are available according to the guidance on plugin layout: SessionStart and SessionEnd, PreToolUse and PostToolUse, Stop and SubagentStop, and then UserPromptSubmit, PreCompact and Notification. This list of hook events comes from the plugin-structure skill in the plugin-dev plugin, kept in the GitHub repository anthropics/claude-plugins-official.